**Rebuilding a thread after a fallback reply: can I drop the fallback beta header, since the fallback already happened?**

No, keep `server-side-fallback-2026-07-01` on that request. After a fallback model answers on a Claude API message thread (beta, header `message-threads-2026-08-12`), the next request carries `"thread": {"type": "create"}` and the whole conversation: earlier turns, the fallback model's response, and your next message. Treat its response like any other. Check `stop_reason` for `"refusal"` and `"schema_enforcement_failed"`, then look in `usage.iterations` for a `fallback_message` entry, which marks a fallback-written reply. Once a response passes the `stop_reason` check and has no such entry, continue the new thread from its `id`.